Lucia, a backend engineer, set up a specialist helper in Claude Code that hunts for slow database queries. It works in one repository, and she has been copying its file into every other service she touches.

That helper is a subagent: a Markdown file with `name` and `description` frontmatter that defines its own system prompt, tool access, and optionally its own model. Defined in `~/.claude/agents/`, a subagent is available across all of Lucia's projects on this machine. The format is the same as a project's `.claude/agents/`, so she can move the existing file over, for example to `~/.claude/agents/query-checker.md`, and drop the copies.

Either Lucia or Claude can invoke it. Each time, the subagent runs in its own context window, which makes subagents useful for parallel work or isolated tasks.